Only what a task needs should occupy the context window, so a Skill arrives piece by piece. On a Skills-supported model like `claude-sonnet-5-5`, the name and description are present in the system prompt from the start. After a matching request comes in, Claude runs `cat` on `SKILL.md` through bash to get the instructions, judges whether referenced files are required, and finishes the job. This staged loading of Agent Skills is called progressive disclosure.